**`get_session_info()`: metadata for one session**

`get_session_info(session_id, directory=...)` is the Claude Agent SDK function for Python that fetches the metadata of a single stored session. It belongs to the session management functions that landed in `claude-agent-sdk` v0.1.51. Use it when the session ID is already known, for instance because the app saved it in its own database next to a user record. In that case it is cheaper than calling `list_sessions()`, which lists every session in the project.

```python
from claude_agent_sdk import get_session_info

# session_id was stored earlier by the app
info = get_session_info(session_id, directory="/path/to/project")
print(info.summary)
```